**Our Amazon Bedrock account serves Claude Fable. Safe to set the retention mode to `none` as part of ZDR setup?**

Leave the mode as it is. Setting it to `none` makes Amazon Bedrock block any model that would store requests or responses, and that setting can block Claude Fable.

Changing the mode is normally a step in offering zero data retention (ZDR) to end customers on Amazon Bedrock, but an account that serves Claude Fable is an exception, and so is a project that serves it. In either case, contact your Anthropic account team instead of making the change.